**Fewer turns, less context, no tokens for the arithmetic**

Collapsing many model turns into one code execution cuts overhead. Doing the filtering and aggregation in that code means the model spends no tokens on those transformations. Keeping each tool's raw result inside the container means Claude's context gains only what the code finally outputs. Together, these effects explain the token savings of programmatic tool calling, a Claude API feature built on the code execution tool at version `code_execution_20260120` or later.